`zoom-rtms`, hosted at github.com/zoom/rtms, is a cross-platform wrapper for RTMS, which stands for Zoom's Real-Time Media Streams. The repository list in the partner-built Zoom plugin (in Anthropic's `knowledge-work-plugins` repository) says it covers Node.js, Python and Go. The listed name and the URL differ: the entry is called `zoom-rtms`, while the repository path is `zoom/rtms`. The same RTMS table describes `rtms-sdk-cpp` as the C++ RTMS SDK, also named librtmsdk.